A gym manager has exported a year of class attendance records. The rows are messy, he has no training in statistics, and the owner wants to know by Friday what the numbers actually show.

Anthropic described this kind of job as turning data into insights when it announced Claude's file creation feature on September 9, 2025. A user gives Claude raw data and gets back polished outputs containing cleaned data, statistical analysis, charts and written insights explaining what matters. For the manager, the steps are to upload the attendance export and describe what the owner wants to understand. The written insights matter here because they explain the findings in words alongside the charts, so he receives an interpretation of the attendance data as well as the cleaned figures and the analysis.